**My homemade container picks up Claude Managed Agents work without complaint. Does that mean it passed some security check?**

It doesn't, because no such check exists. Anthropic neither inspects nor verifies the image of a self-hosted sandbox, and a supply-chain compromise inside it can't be detected from Anthropic's side. Image quality and runtime hardening in this beta feature are your work. Recommended practices include three steps: run as a non-root user, make the root filesystem read-only, and drop the Linux capabilities that the sandbox has no use for. Go through your container definition and confirm each one yourself.